An operations analyst at a call center wants to hand Zoom a batch of work and later see everything that has been queued. In the Zoom AI Services API, both tasks use the same path, and the HTTP method decides which one happens.

The AI Services reference in the Zoom plugin, a partner-built Claude plugin in Anthropic's knowledge-work-plugins repository, lists them this way. Sending `POST` to `/aiservices/scribe/jobs` submits a batch Scribe job; its operation ID, the name the OpenAPI document gives the call, is `submitBatchAsr`. Sending `GET` to that path lists batch jobs, under the operation ID `listBatchJobs`. With the base URL `https://api.zoom.us/v2`, his two requests are:

```
POST https://api.zoom.us/v2/aiservices/scribe/jobs
GET  https://api.zoom.us/v2/aiservices/scribe/jobs
```